Genealogy searches can sprawl. An agent that traces a family line through archive lookups tended to spend heavily on the first two generations and reach the later ones with little left of what its developer meant to spend. Lowering the per-request output limit only produced truncated replies.

The tool for pacing on Claude Platform is a task budget. It tells Claude how many tokens an agent loop has, so it applies to the whole task rather than to one call.

A task budget is a target and not a cap, so the developer can't rely on it as a guaranteed ceiling. `max_tokens` is the hard limit, covering thinking (Claude's reasoning) and text together, but it binds a single request, and every request in a tool loop has its own. The budget paces the search, and `max_tokens` caps each call.